Two subsidiaries of a solar installer use Claude differently: one builds on the API through a Claude Console (Claude Platform) organization, and the other works in Claude Enterprise (claude.ai). A developer wants to know which parts of one admin library can serve both.

Both organization types use the same Admin API under `https://api.anthropic.com/v1/organizations/`, but they authenticate with different Admin API keys and each reaches its own subset of endpoints. The library therefore needs a key per organization.

The shared core has three parts:

- Members and invites, which are the same endpoints for both types
- The IP allowlist endpoints, in beta for both
- Usage and cost reports through the Usage and Cost Analytics API

Other features need a branch by type. Groups exist only for Claude Enterprise, for example, and workspaces only for Claude Console.